**Which RAG work waits for the user and which does not**

Some work in a retrieval-augmented generation (RAG) system for Claude cannot begin until a question exists: embedding that question, searching for the closest stored embeddings, and assembling the prompt for Claude. The other three steps need only the document, so they are finished in advance. The text is split into chunks, each chunk is converted to a numerical embedding, and the embeddings go into a vector database. Claude Academy's "Building with the Claude API" course calls this advance work preprocessing.